`{PARTIALS_FIN}` is a placeholder in the FINALIZE BRIEF of `/math-proof:siege`, a skill in the math-proof Claude Code plugin. It is empty in the SHORT tail (SHORT and FULL are the two forms of the stage after the rounds) and whenever R < ESC_ROUND, where R is the final round's number and ESC_ROUND is the round from which larger waves are allowed. In the FULL tail with R ≥ ESC_ROUND, it limits "Other routes" to routes only sketched or not pursued. Every PROVED reduction, reformulation or special case bearing on the goal then belongs in the body, written out in full, the most general first.